**Q: I want a daily report of Managed Agents deployment runs, midnight to midnight, without counting a run twice. What are my date filters?**

`GET /v1/deployment_runs` in the Claude API (Managed Agents, beta) has four optional date-time parameters that filter on creation time:

- `created_at[gt]`: strictly after, exclusive
- `created_at[gte]`: at or after, inclusive
- `created_at[lt]`: strictly before, exclusive
- `created_at[lte]`: at or before, inclusive

For back-to-back days, pair an inclusive start with an exclusive end. A run created exactly at midnight then lands in one report only.

```bash
curl -G https://api.anthropic.com/v1/deployment_runs \
    --data-urlencode 'created_at[gte]=2026-11-02T00:00:00Z' \
    --data-urlencode 'created_at[lt]=2026-11-03T00:00:00Z' \
    -H 'anthropic-version: 2026-10-21' \
    -H 'anthropic-beta: managed-agents-2026-04-01' \
    -H "Authorization: Bearer $ANTHROPIC_API_KEY"
```